Workflow runs in Claude Managed Agents (beta; not on Amazon Bedrock) execute many agents in the background, and every one of those agents uses tokens. Runs should therefore be kept to the tasks that need them. The system prompt draws the line by naming the domain tasks that call for a run and the small tasks to handle directly:

```text
You review contracts. When you're asked to review more than a few contracts, start a workflow run that reads them in parallel and combines the findings. Review one or two contracts yourself, without a run.
```